When a person wants Claude to take on a whole job and see it through, drawing on their calendar, email, files, messaging app, the web and other tools they have connected, the Anthropic product built for that is Claude Cowork. The person hands over the task, and Claude works across those sources until it is finished.